**Design note: a test loop for MCP server development**

*Decision.* While a Python Model Context Protocol (MCP) server is under development, its basic functionality is tested in the MCP Inspector and not through a complete application. The inspector is built into the Python MCP SDK, opens in a browser, and supports real-time debugging and testing.

*Reasoning.* Connecting the server to a full application just to learn whether a tool works adds setup that the inspector makes unnecessary. Skipping it speeds up development and makes it more reliable, and the inspector becomes essential once the server grows in complexity.

*The loop.* Each iteration has four steps:

1. Change the server code.
2. Restart the inspector.
3. Test the tools immediately.
4. Verify the results.

*What step 3 involves.* The developer picks a tool, supplies its inputs and runs it. For a reading tool such as `read_doc_contents`, that means entering a document ID like `deposition.md` and clicking "Execute Tool", the version 2 name for the button that version 1 labeled "Run Tool".

*What step 4 involves.* Tools that alter data get a follow-up read. After `edit_document` runs with its `doc_id`, `old_str` and `new_str` values and reports success, the read tool is run once more to confirm that the edit reached the document.

*Keeping track.* The inspector displays a history of tool calls, located on the left side in version 1. It shows what has been tested so far and makes earlier operations easy to repeat.